**`400` with no error code in the project tags beta**

A `400` error with no error code from the Claude Admin API's project tags endpoints (beta) has a few possible causes:

- The body or a query parameter is malformed.
- The request breaks the limit on tag keys in a request or on tags on a project.
- An ID lacks a prefix that the endpoint expects, such as the ID in a classic project's URL.